Consider an application in which Claude has so far only run Python calculations, and which now needs Claude to issue shell commands and to create and edit files as well. The legacy code execution tool, `code_execution_20250522`, cannot cover the new needs because Python is its only capability. Bash commands and file operations come with `code_execution_20250825` or any later version, and the Python calculations keep working exactly as they did. One caution applies to the upgrade on the Claude API: results arrive in new block types, which matters to code that parses responses.